**Q: I wrote a Claude Code mod that hooks `turn.step`, and on my company laptop the tool input arrives as empty pieces and then all at once. Is something broken?**

That is expected where the built-in sec-default mod is seated, as it is on a machine with managed settings unless managed `prependPlugins` says otherwise. Sec-default remembers each input the model sends so that a person's mod (one the person installed) can't carry out the call before it is allowed. Where such a mod hooks `turn.step`, a call's input pieces reach it together, once sec-default has been told of the call. Until then the mod receives empty pieces. The engine tells sec-default by a `tool.call` that runs nothing.